Keeping a GEO study's metadata as a JSON file takes one extra option on the command that fetches it.

```bash
python scripts/sra_geo_fetch.py info GSE110004 -o study_info.json
```

Here GSE110004 is the study's GEO ID and `study_info.json` is the file that receives the information. The option responsible is `-o` on the `info` subcommand of `sra_geo_fetch.py`, a script in the nextflow-development skill of Anthropic's bio-research plugin.